An e-bike manufacturer's release-coordination agent talks to two hosted services, and the developer planned to build a lookup table saying which token belongs to which service.

Claude Managed Agents does that pairing itself. Credentials for MCP (Model Context Protocol) servers live in a vault, the credential store that Anthropic manages. Each vault credential is tied to one MCP server URL, and Anthropic matches credentials to the agent's declared servers by that URL. The developer only attaches the vault in the session create request:

```json
{
  "agent": "agent_abc123",
  "environment_id": "env_abc123",
  "vault_ids": ["vlt_abc123"]
}
```

Matching is normalized: scheme and host are lowercased, and default ports and trailing slashes are stripped. A different path, subdomain or non-default port breaks the match, and when nothing matches, the connection is attempted unauthenticated.